**The `ce-claude-code-managed-settings-2026-10-06` beta header**

`ce-claude-code-managed-settings-2026-10-06` is the beta value that every request to the Claude API endpoint `GET /v1/organizations/claude_code/managed_settings/configuration` must carry. It goes in the `anthropic-beta` header:

```
anthropic-beta: ce-claude-code-managed-settings-2026-10-06
```

The endpoint answers `404` when the header is absent. It also answers `404` when the calling organization is not enabled for this beta. The Claude Code Managed Settings API, which includes this endpoint, is in beta and available only to Claude Enterprise organizations.